Empty results are frustrating Viktor. He is matching Claude Code's per-session numbers to those of the process hosting the sessions, both sides show a label called `session_id`, and his query returns nothing.

Viktor's hosts are runners in a Claude Code self-hosted environment (public beta on Team and Enterprise plans). On port 9464, where a session's child process serves metrics at the default `--capacity 1`, `session_id` holds Claude Code's own `session.id`, which matches no runner series. The join belongs on `ccr_session_id`, which `label_replace` adds to the runner's metric:

```text
sum by (ccr_session_id) (claude_code_cost_usage_total)
and on (ccr_session_id)
label_replace(
  claude_code_self_hosted_runner_session_idle_seconds > 600,
  "ccr_session_id", "cse_$1", "session_id", "session_(.*)"
)
```

Should the Claude Code metrics lack a `ccr_session_id` label, Viktor checks that `OTEL_METRICS_INCLUDE_SESSION_ID` isn't set to `false`.